Game developer Ravi put a clock in the bar at the bottom of Claude Code, but it freezes whenever the session goes quiet. The git information also goes stale while background subagents make changes and the main session sits idle.

By default, the Claude Code status line runs its command only on events, such as a new assistant message arriving. The optional `refreshInterval` field of the `statusLine` setting re-runs the command every N seconds in addition to those event-driven updates. The minimum value is `1`.

```json
{
  "statusLine": {
    "type": "command",
    "command": "~/.claude/statusline.sh",
    "refreshInterval": 5
  }
}
```

With this value the script also runs every five seconds. Both of Ravi's symptoms are cases the field is meant for: time-based data such as a clock, and git state changed by background subagents during idle periods. Leaving it unset keeps the command running only on events.